The Terraform provider for Claude Platform manages Claude Platform resources as code. It launched in beta on December 3, 2026, and installs from the Terraform Registry with the source address `anthropics/anthropic`. On the organization side, it handles resources such as workspaces, service accounts, Workload Identity Federation issuers, and federation rules. On the Claude Managed Agents side, it handles resources such as agents, environments, vaults, and skills.